**Q: My Claude Code hook on web fetches has always handled just a URL and a prompt. Now I'm seeing `offset: 100000` in the input. Is that a line number, like when reading files?**

No, it counts characters. The `WebFetch` tool fetches and processes web content, and a `PreToolUse` hook receives `url` (where to fetch from) and `prompt` (the prompt to run on the fetched content) in `tool_input`. On Claude Code v2.1.290 or later, the input can also include the optional number `offset`: how many characters to skip from the start of the page. Claude sets it to keep reading a long page. The `Read` tool's `offset` is the one that means a line number.

```json
{
  "url": "https://example.com/api",
  "prompt": "Extract the API endpoints",
  "offset": 100000
}
```